**Optional members of the browser toolset**

`javascript_exec`, `file_upload`, `read_console` and `read_network` are the four optional members of Claude's browser use tool. The `browser_toolset_20260801` entry declares 31 member tools in total, but these four are disabled by default and appear only once you enable them. For security, keep `javascript_exec` and `file_upload` off unless you need them. Adding the plain entry, with no `name`, to `tools` in a Messages API request gives Claude the other 27:

```json
{
  "tools": [
    { "type": "browser_toolset_20260801" }
  ]
}
```